**Q: Quick one: how do I get the token count for MCP server instructions in the TypeScript Agent SDK?**

Call `getContextUsage()` on the Query object and search `categories` for the row whose `id` is `mcp_instructions`:

```typescript
// q is the Query object that query() returned
const usage = await q.getContextUsage();
const row = usage.categories.find((c) => c.id === "mcp_instructions");
```

The count is in `row.tokens`, and it covers the usage notes that connected MCP servers supply and Claude Code adds to context. Check `row` before reading from it, because it is `undefined` if no connected server supplies instructions. The `id` field on `categories` rows requires Agent SDK v0.3.304 or later.